Imagine an agency sends Anthropic a demand for "any information about anyone who discussed a certain topic." Leticia, a librarian who follows how organizations respond to sweeping record requests, asked whether Anthropic would have to go along with something that wide and fuzzy for Claude users.

Anthropic's policy on government requests for user information addresses scope directly: Anthropic may reject requests that are overly broad or vague. This sits alongside its practice of evaluating every request to ensure it is legally valid. The wording is "may," so the policy describes an option Anthropic can use rather than a promise to refuse every wide request. For Leticia's example, the relevant point is that breadth and vagueness are stated grounds on which Anthropic can decline a government request.